**Q: Code review comment says "don't touch prior turns, see preserved thinking." What is that pointing at?**

Your reviewer means the "Preserved thinking" page on Claude Platform: https://platform.claude.com/docs/en/build-with-claude/preserved-thinking. It explains why a request can come back with a 400 error when two things happen together: your application sends thinking blocks back to Claude, and it has edited earlier turns of the conversation. This applies to Claude Opus 5.6 (`claude-opus-5-6`), which has adaptive thinking always on. If your change rewrites conversation history in a code path that also passes thinking blocks along, read that explanation before merging. Other 400 causes on Claude Opus 5.6, such as prefill, sampling parameters or forced tool use, are covered separately under "Request requirements" in the model's migration guide.